**GetCredential in Claude Managed Agents**

GetCredential returns the metadata of a single credential in Claude Managed Agents (beta). A credential is an individual secret stored inside a vault, and a vault is a credential store that Anthropic manages on the developer's behalf. The request identifies both the vault and the credential in its path.

```
GET /v1/vaults/{vault_id}/credentials/{credential_id}
```

Its counterpart in the Python and TypeScript SDKs is `client.beta.vaults.credentials.retrieve`.